Holding paging back until a shadow period has ended is the sequence shown in the fictional web-shop run of Anthropic's On-Call Kit. The team added its handoff routine first and then alert-watch, which spent two weeks in shadow mode sending output to a review channel instead of the live threads. For status, the kit's default applied: people get it on demand by asking in the channel. This ordered rollout of routines is Phase 4 of setup, called Install.